**Call shape of `client.beta.agents.update` for a system prompt change**

`client.beta.agents.update` can replace the system prompt of a Claude Managed Agents agent. In the Anthropic Python SDK, where the method is in the `beta` namespace, the agent ID goes first as a positional argument. Two keyword arguments follow: `version`, the agent's current version, and `system`, the new prompt text. With `client` as an `Anthropic()` client and `agent` as an existing agent object, the pattern is:

```python
updated = client.beta.agents.update(
    agent.id,
    version=agent.version,
    system="You navigate GitHub repositories. Be terse.",
)
```

The result, `updated`, is a new version of the agent.